Tunde, a data engineer at a publishing firm, is loading remote Claude session transcripts into a database. His first draft assumes every entry is a plain string, and he wants to know what shapes an entry can really hold before he designs the tables.

In the Claude Compliance API, the endpoint `GET /v1/compliance/apps/sessions/remote/{claude_remote_session_id}/messages` uses an object called `MessageListResponse`. Each such object represents a single entry in a remote session transcript. Its `content` is a discriminated union, which means that each block is one of a fixed set of kinds and can be told apart from the others. There are four kinds:

```
text
tool_use
tool_result
control
```

A loader that only expects `text` would miss the other three. Tunde's code needs a branch for each of `text`, `tool_use`, `tool_result` and `control` blocks so that every part of an entry's `content` is handled.